**Q: Listing past events with `events->list()` works, but I want them pushed live from my Claude Managed Agents session. What's the PHP call?**

The Anthropic PHP SDK opens the live server-sent event (SSE) stream with `$client->beta->sessions->events->streamStream()`. The name really does repeat the word. Its first argument is the session ID, and it also needs a streaming transporter, meaning an HTTP client that streams the response instead of buffering it. Pass that client in `requestOptions`. Without it, the call goes through the default buffered client and never returns.

```php
$streamingClient = new GuzzleHttp\Client(['stream' => true]);

$stream = $client->beta->sessions->events->streamStream(
    $session->id,
    requestOptions: ['transporter' => $streamingClient],
);
```

Managed Agents lives under the SDK's `beta` namespace, which is why the path starts with `$client->beta`.